# How to prepare for Step 4 of the clinical-trial-protocol skill

Step 4 of the clinical-trial-protocol skill in Anthropic's life-sciences repository writes the operational, assessment and statistical part of a clinical study protocol, Sections 8-11. That part covers efficacy and safety assessments, adverse event reporting, the statistical analysis plan with its sample size calculation, regulatory/operational considerations, and references. The step depends on earlier work, so check the following before it runs.

**1. Confirm that six files are present.**

- `waypoints/intervention_metadata.json`, which must contain the `protocol_template` field from Step 2
- `waypoints/01_clinical_research_summary.json`
- `waypoints/02_protocol_foundation.md`, holding Sections 1-5
- `waypoints/03_protocol_intervention.md`, holding Sections 6-7
- `waypoints/02_protocol_metadata.json`, which must show `step_3_status: "completed"`
- `scripts/sample_size_calculator.py`

**2. Finish Step 3 first.** The skill tells Claude to open by reading `waypoints/02_protocol_metadata.json`, checking that `step_3_status` is "completed", and confirming that the files for Sections 1-5 and Sections 6-7 exist. When Step 3 is unfinished, Claude is instructed to display this error and exit:

```
Error: Step 3 must be completed before Phase 4.
Phase 3 status: [current status]

Please complete Step 3 first to generate intervention details (Sections 6-7).
```

**3. Know what follows a passed check.** The sample size calculation comes next, which involves asking the user for parameters and running the calculator script. Step 4 then reads the protocol template and shared guidance and synthesizes the content for Sections 8-11. It finishes by writing those sections, concatenating the whole protocol, and updating the protocol and intervention metadata.